Claude Duet (research preview) offers three easy starting points. A person can give it one small task from today's list, such as "Clear out anything in my inbox that I don't need to read," to see how it works in their apps. They can send a whole to-do list in one typed or spoken message, in any order, and Claude Duet can answer the quick questions right away and turn the rest into tasks. Or they can ask what it could take on, and it suggests tasks from their email and calendar to choose from.